**Claude for Teachers: what teachers and administrators each get**

Claude for Teachers, in its free Enterprise offering for US K-12 schools and districts, serves two groups. Teachers get the same teaching skills and connection to academic standards in all 50 states. Administrators, according to Anthropic, "get the controls they need to roll it out." The offering lets a school or district extend Claude for Teachers to every teacher, and it costs nothing for organizations that qualify.